According to the README of Anthropic's Claude for Law School Clinics plugin, 120+ law schools run their case management on Clio. The plugin, `legal-clinic` in the claude-for-legal repository, begins with file upload as its way of receiving case material. Pulling case data directly into the `/client-intake` (structured intake) and `/status` (case summary) commands would become possible with a Clio connector, which the README describes only as an optional integration for the future.